**Q: My Zoom Meeting SDK app on Linux will fetch its JWT with curl. What do I install, and does it differ between Ubuntu and CentOS?**

It differs. The Meeting SDK Linux reference in the partner-built Zoom plugin for Claude (anthropics/knowledge-work-plugins) gives a package set for fetching a JWT (JSON Web Token) with curl on Ubuntu 22/23. It has four packages, libcurl4-openssl-dev, openssl, ca-certificates and pkg-config:

```bash
apt-get install -y \
    libcurl4-openssl-dev \
    openssl \
    ca-certificates \
    pkg-config
```

On CentOS 8/9, the equivalent step is labeled "Curl support" and installs two development packages, openssl-devel and libcurl-devel, with yum:

```bash
sudo yum install -y openssl-devel libcurl-devel
```